The plan for evaluating a dog-training tips app on the Claude API called for five repeats of every case, but the baseline ran with only two. Its developer now has to state how much the score could move by chance, and she reaches for the planned figure.

That quantity is the noise floor, and it comes from the baseline run at the rep count it actually used, so R is 2 here. The noise floor is half the width of the 95% confidence interval of the paired difference on the target metric. It is evaluated at the current n × R, where n is the number of cases and R is the number of reps per case. Her metric is a pass rate, so `1/sqrt(n·R)` gives a rough value. She then sets that number beside the headroom and the smallest gain she would ship.